# Claude Code as a case study in layered context management

Claude Code uses more than one context strategy in production. It applies compaction, which condenses a long conversation into a summary so that work can continue, and it pairs this with two complementary memory systems for persistence across sessions. The two systems differ in who writes them.

CLAUDE.md files come from the user. A developer writes instructions and rules into them, such as coding standards, the project's architecture and its workflows, and checks the files into source control.

Auto memory comes from the model. Claude records learnings and patterns there on its own, including build commands, debugging insights and preferences that it discovered from corrections.

Both are useful forms of memory for Claude Code, and together they show that memory can take different shapes for a single agent.

The design illustrates a principle that also applies to agents built on the Claude API, which offers compaction, tool-result clearing (dropping old, re-fetchable tool results) and a memory tool. These three compose rather than compete because they address different parts of the context problem. Compaction and clearing govern the contents of the current context window. Memory carries information outside the window so that it is still available in a later session. A developer layers whichever of them the workload calls for.

Compaction and clearing can be shaped to a use case too. They have configuration knobs, including the trigger thresholds at which they fire, custom instructions, and the list of tools to exclude. Their default behavior is a starting point; the right settings follow from what the agent actually does and how its context grows.